**Two errors and a missing block: a triage note**

You end a Messages API request with your own `assistant` text on a Claude 4.5 or earlier model, and something goes wrong. If the status is 400, read the error's `message`, which says what caused it. The text may finish with whitespace, or the request may also ask for structured outputs through `output_config.format`. If the call succeeds but has no `thinking` block despite `thinking.type` being `enabled`, the API treated extended thinking as off. All three outcomes are limits of the prefill, the name for that closing `assistant` message.